# Four Inputs Compared: How Each Feeds the Initiating-Coverage Report

Report Assembly, Task 5 of the `initiating-coverage` skill in Anthropic's `financial-services` repository, cannot be completed without four earlier work products. They differ in form and in how the final DOCX report draws on them.

| Task | Required work product | Place in the report |
|---|---|---|
| 1 | Company research document, 6,000-8,000 words | Copied verbatim |
| 2 | Financial model with all 6 tabs | Every financial table extracted from Excel |
| 3 | Valuation analysis with price target and recommendation | Required input, verified before writing starts |
| 4 | Zip file of 25-35 charts | Every chart embedded throughout the document |

The Task 1 research has a stated share of the result. Referred to as "Company 101" content, it goes into the report whole, all 6,000-8,000 words, and accounts for 40-50% of the finished document. Its contents are checked beforehand. The pre-assembly checklist looks for bios of 3-4 executives running 300-400 words apiece, an analysis of 5-10 competitors, and an assessment of 8-12 risks.

The financial model and the charts arrive as separate files, and their material is moved into the document. No table in the Excel model is to be skipped, and each chart is to be placed in the report.

One instruction applies to all of the writing. Claude is told to spare no tokens or effort on this final deliverable, to spend the entire token budget if that is what the work needs, and to write each section as full content.